# The CwdChanged hook in Claude Code

A hook is a handler that Claude Code runs automatically at a point in its lifecycle. The `CwdChanged` event fires when a shell command in the main conversation changes the working directory, for example when Claude runs `cd`. It supports no matchers and fires on every occurrence.

**Input.** Along with the fields common to all hooks, the handler receives `old_cwd`, the directory that was left, and `new_cwd`, the directory that was entered:

```json
{
  "session_id": "abc123",
  "transcript_path": "/Users/.../.claude/projects/.../transcript.jsonl",
  "cwd": "/Users/my-project/src",
  "hook_event_name": "CwdChanged",
  "old_cwd": "/Users/my-project",
  "new_cwd": "/Users/my-project/src"
}
```

**Output.** Claude Code reads two fields from the hook's JSON output and discards `continue`.

- `watchPaths` is an array of absolute paths for the `FileChanged` event, which runs hooks when a watched file changes on disk. The array replaces the current dynamic watch list rather than extending it. An empty array clears that list, which is typical when entering a new directory. Paths named in the `matcher` configuration are always watched, whatever the array holds.
- `systemMessage` appears as a brief terminal notification in interactive sessions. It doesn't reach the SDK message stream.

The event has no decision control, so a `CwdChanged` hook can react to a directory change but can't block it.

**Environment lifetime.** Both `CwdChanged` and `FileChanged` hooks have access to `CLAUDE_ENV_FILE`, a file through which a hook passes variables to later Bash commands. The variables a `FileChanged` hook writes there persist into subsequent Bash commands until the next `CwdChanged` event, at which point Claude Code clears them. The same limit applies to variables written by a `CwdChanged` hook.